**OpenTelemetry differences after Claude Code 2.1.312**

Teams reading Claude Code's OpenTelemetry data saw two differences from October 27, 2026, with version 2.1.312. Real server names replaced the value `custom` for one group of MCP servers: remote ones with a fixed URL that are declared by a plugin from the official Anthropic marketplace. The field carrying those names is `mcp_server.name`. One event was also no longer sent, namely `claude_code.safety_event`.